**Worked example: one stream, many threads asking for answers**

A team runs a document-processing agent on Claude Managed Agents (beta) with the Python SDK. The agent has subagents and dynamic workflows, whose runs handle work with many pieces in threads of their own. The client reads only the session stream.

First, a subagent's tool call pauses under `always_ask`. The request appears on the primary thread, tagged with the subagent's `session_thread_id`. The same cross-posting would happen for an `auto` call with no determination or a custom tool awaiting its result.

Next, a workflow run opens and its threads begin calling tools. These calls are cross-posted as well. The client answers each as its event arrives and does not hold out for a `requires_action` idle. Async tools follow a matching rule: respond at the call's own event, not from an idle.

One handler serves all these approvals:

```python
confirmed = set()

def handle_tool_use(event):
    if event.evaluated_permission != "ask" or event.id in confirmed:
        return
    reply = {
        "type": "user.tool_confirmation",
        "tool_use_id": event.id,
        "result": "allow" if approve(event) else "deny",
    }
    client.beta.sessions.events.send(session.id, events=[reply])
    confirmed.add(event.id)
```

The team's own `approve()` prompts an operator or applies a rule, and returns a denial during unattended runs. The `confirmed` set keeps an ID from being confirmed twice.

No thread identifier is sent back. The server finds the right thread from `tool_use_id` on a `user.tool_confirmation`, or from `custom_tool_use_id` on a `user.custom_tool_result`.